Every job at a subtitle-localization shop starts with two inputs: a transcript file and a GitHub repository of glossaries. While the agent ran in an Anthropic-managed container, both were attached when the job began. Now the commands are moving to the shop's render servers, and the developer wonders how the inputs will arrive.

Those attachments were the `file` and `github_repository` session resources of Claude Managed Agents (beta), and they belong to cloud environments. A self-hosted sandbox, where a worker program that you run executes the agent's bash and file tool calls on your machines, supports neither one. The shop has to stage each transcript itself so that the worker's sandbox has it, and mounting the glossary repository is the shop's responsibility too. If the tools don't have to run on the shop's servers, a cloud environment keeps file and repository mounting managed by Anthropic.